Retention of local sessions (those on users' machines) in the Claude Enterprise Compliance API is 6 years by default. If the organization has set a finite custom conversation retention period, that period applies instead, and organizations with HIPAA readiness enabled keep captured content for 30 days. Anthropic holds this data. Remote sessions are held by Anthropic as well, but they have no default retention period. Data from OpenTelemetry logging, the alternative for Cowork and Claude Code, lives on your infrastructure under your policies.